Reviewing a pull request for a car-wash membership app, a developer notices that a teammate labeled the proxy container for the Claude connection as version 3.0.0 and left its fingerprint empty. The label mixes up two numbers. In MCP tunnels for Claude Enterprise, 3.0.0 is the release number, taken from the Helm chart version, and the proxy image has a version of its own. Release 3.0.0 of the tunnel stack, dated December 15, 2026, shipped the proxy image as follows:

```text
Name:    tunnel-gateway
Version: v1.0.0
Digest:  sha256:c146ff0fe686494319ef97252d598165e0ae04f75ab0be15b1639bb4db176593
```

The reviewer asks for `tunnel-gateway` at `v1.0.0`, with the `sha256:` digest filled in as the fingerprint. On Docker Compose, digests like this one in the deployment directory's `.env` file are also how a deployment is matched to its release.